Removing a Zoom task through the "Delete a task" API has dedicated classic OAuth scopes: `tasks:delete` for a user's tasks and `tasks:delete:admin` for an account's tasks. Reading follows the same user and account split in the scope list that the Zoom plugin for Claude keeps in Anthropic's knowledge-work-plugins repository. "Get task details" and "List tasks" appear under `tasks:read` for a user's tasks and under `tasks:read:admin` for an account's tasks.